`path` is the required field of a `sandbox_path` resource, the entry in a Claude Managed Agents create-session request on Amazon Bedrock (beta, `POST /anthropic/v1/sessions`) that refers to something the sandbox already holds. Its value is the absolute path of that folder or file. The limit is 1024 printable ASCII characters. A ".." segment is not allowed, and neither is a template variable. The pattern is `^/[\x20-\x7E]*$`, with a minimum length of 1.

```json
{ "type": "sandbox_path", "path": "/opt/data/reports" }
```